The artifact content endpoint of the Compliance API (Download artifact content) returns JSON, unlike the binary file content endpoint. An artifact is a versioned document the assistant wrote in a Claude Enterprise chat, and the endpoint takes a `version_id`, not the artifact's stable `id`. The response has `content`, holding exactly that version's text, plus `title` and `artifact_type`. Get artifact metadata computes `size_bytes` and `md5` over the UTF-8 encoding of the text, so compare them with `content` and not with the whole body.